Gareth already has parsing code for ordinary MCP tool replies. After switching a slow test-suite tool to run in the background, he assumes the delayed output needs a second parser.

His existing one will do, under SEP-1686 (Tasks, created 2025-10-20), the historical record of the experimental tasks feature in the `2025-11-25` Model Context Protocol specification. The `tasks/result` request retrieves the result of a completed task and takes this parameter:

```typescript
{
  taskId: string; // The task identifier to retrieve results for
}
```

The response has the same structure that the original request would have returned without task augmentation, so a `tools/call` task yields a `CallToolResult` structure. Timing matters: the server must return an error if the task's status is anything other than `completed`. Gareth may repeat the call while the task remains available. The draft specification places tasks in the `io.modelcontextprotocol/tasks` extension (SEP-2663).